**Where MCP reports how a release went**

Someone who wants to know how long Specification Enhancement Proposals (SEPs) waited in the review queue for a Model Context Protocol (MCP) release, or about critical fixes that came after hard freeze, has a published account to read. The same account addresses readiness at soft freeze, the availability of SDK betas, and how heavy the release managers' workload was while cycles overlapped. MCP's release managers publish it following every release, and it is called the retrospective.